**What does the self-hosted Agent Proxy actually do with a request from a Claude Code runner? And does the orchestrator go through it too?**

In a Claude Code self-hosted environment (public beta on Team and Enterprise plans), runners and their sessions send requests to the self-hosted Agent Proxy, which you run in your network to add saved credentials to sessions' requests. The proxy checks the requests with Anthropic, forwards API calls to Anthropic, and forwards allowed requests to the hosts that sessions call. Those checks send request details to Anthropic.

The optional orchestrator, which starts runners, takes a different path and polls Anthropic directly. The Agent Proxy is itself in public beta and needs Claude Tag.